A move from experimental technology to production infrastructure is how Anthropic characterized the recent course of AI agents, meaning systems that reason, decide and act on their own. By Anthropic's account, the change had taken place over the preceding several months, and enterprises were by then using agents in production. That assessment appeared in The 2026 State of AI Agents Report.